**Mailbox files in Claude Code agent teams**

Each agent's mailbox is a JSON file:

```text
~/.claude/teams/{team-name}/inboxes/{agent-name}.json
```

Claude Code validates every entry when reading it. Entries that don't match the message format are reported as errors and removed, and valid messages are still delivered. A message is reported as sent only when the write to the recipient's file succeeds, whether it is plain text or a structured protocol message such as a plan approval or shutdown request. If the write fails, for example on a full disk or an unwritable directory, the sending agent receives an error and nothing is sent. Agent teams are experimental (`CLAUDE_CODE_EXPERIMENTAL_AGENT_TEAMS=1`).